**Q: If Claude Fable 5 can carry a task end to end, I'd guess Hebbia still breaks jobs into steps anyway. Correct?**

Correct. Hebbia's position is that decomposing the work into steps still matters, "no matter how brilliant the model is," because firms want control over which documents feed the analysis and how each step is built. For that reason, as of July 2026 Hebbia was adopting the Claude Agent SDK to compose its finance jobs as smaller, repeatable, checked steps rather than as a single model run. Hebbia builds research and diligence software for customers such as asset managers, investment banks and law firms.